An internal-tools developer at an architecture firm maintains a catalog of the staff's Claude Enterprise chats. Her code assumes that any chat mentioned in the event log can still be fetched, and that shortening how long chats are kept will also shrink the log.

Both assumptions fail, because the Compliance API keeps two separate clocks. The Activity Feed, which logs who did what and when, retains 6 years of activity independently of the organization's content retention policy. Chat, file, and project content follows the retention rules that the organization has configured. Those rules are indefinite by default, and a user can delete content sooner.

Her catalog should therefore handle a chat-creation event whose chat is gone, and it should not expect a change in the content policy to remove events from the Activity Feed.